**Claude Code's two roles with Opus 5.6 prompts**

Claude Code relates to the Claude Opus 5.6 prompt patterns in two ways. It doesn't need them added to itself, because it builds its own requests and prompts; the patterns are for applications that call the Claude API directly. It can, however, update such an application's prompts when given this command:

```text
/claude-api update my prompts for claude-opus-5-6 using https://platform.claude.com/docs/en/build-with-claude/prompt-engineering/prompting-claude-opus-5-6. Only fix behavior that I confirm.
```